A fitness analytics company has Claude run short scripts on workout data, with no web lookups involved. The product manager wants to know what running the code adds to the monthly bill beyond tokens.

On the Claude API, the code execution tool is billed by execution time when the request includes neither `web_search_20260209` (or later) nor `web_fetch_20260209` (or later). This time is tracked separately from token usage, under three rules:

- Execution time has a 5-minute minimum.
- Every organization gets 1,550 free hours each month.
- Past that allowance, the price is $0.05 USD per hour, per container.

Suppose the organization accrues 2,000 container hours in a month. The 450 hours above the allowance cost $22.50, and a month at or under 1,550 hours adds nothing. Since the company's scripts are brief, its forecast should apply the 5-minute minimum instead of raw seconds.